**`thread_continue_in_flight`: wait or replay**

`thread_continue_in_flight` is the 400 `error_code` for a continue request that collides with another request on the same message thread. Message threads, a beta of the Claude Messages API (header `message-threads-2026-08-12`), hold a conversation on the server between requests. The first option is to wait for the other request and then put its response `id` in `previous_message_id`. The second is a replay, meaning the full conversation from your own copy sent in a new request with `"thread": {"type": "create"}`.